**Q: For urgency, lead-triage just counts how many notes a contact has, doesn't it?**

A: No, the note count alone cannot trigger the keyword check. The lead-triage skill in Anthropic's small-business plugin scores urgency from lead age, stage duration and notes containing "urgent / ASAP / deadline / budget approved". Finding those words means reading the text of the notes, so the skill requires Claude to actually fetch the note bodies through HubSpot's contact → notes association. The steps are in the "Fetch note bodies" part of the skill's scoring reference, reference/hubspot-scoring.md. Knowing that a contact has notes says nothing about whether any of them contains one of those phrases.